`{"type": "enabled"}` is the `thinking` value that activates extended thinking in the Claude Messages API, and it travels with `budget_tokens`, the number of tokens Claude aims to think with. Two bounds apply to that number: a minimum of 1,024 tokens, and a value less than `max_tokens` so the answer has room.

```python
max_tokens=8000,
thinking={"type": "enabled", "budget_tokens": 4000},
```

These Python arguments satisfy both bounds. The mode is deprecated and works on earlier models such as Claude Haiku 4.5, not on Claude 4.7 or later.